# Architecture decision record: treating `claude-opus-4-8` as a pinned dependency

**Context.** Our summarization service calls Claude Opus 4.8 through the Claude API. Team policy says that every external dependency must be pinned to an exact version. A reviewer asked whether a model ID with no date satisfies the policy.

**Decision.** We send `claude-opus-4-8` as is and count it as pinned.

**Reasoning.** From the Claude 4.6 generation onward, the dateless ID is the canonical ID of a release and maps to a single fixed snapshot. A date would add nothing. The ID is also not an evergreen pointer to the latest or best-performing model: Anthropic does not update the weights or configuration behind an existing ID, and an updated version arrives under a new ID.

**Consequences.**

1. Upgrades are our job. Adopting a newer Claude model means editing the ID in configuration.
2. We track end of life for this exact ID. Each model ID, dated like `claude-haiku-4-5-20251001` or dateless like `claude-sonnet-4-6`, has a distinct deprecation and retirement schedule, so dates for another ID tell us nothing about `claude-opus-4-8`.
3. We do not promise identical behavior forever. Pinning fixes the weights, while the serving infrastructure around them, such as the request router, safety classifiers and sampling logic, can be updated. Such updates occasionally cause minor observable differences.
4. If Claude Opus 4.8 output shifts unexpectedly after a stable period, investigation starts from an infrastructure update as the most likely cause, because the weights for the ID have not moved.